**Spotting blocked domains in Claude Tag events**

*Searching the Activity Feed for `action` equal to `block` returns nothing, yet our Claude Tag Bundle has block entries. Wrong field?*

Right field, wrong value. A block entry appears as `deny`. On the rule events `ccr_agent_proxy_rule_created` and `ccr_agent_proxy_rule_updated`, `action` takes one of three values, which this Python mapping labels:

```python
ACTION_LABELS = {
    "allow": "allow entry",
    "deny": "block entry",
    "require_approval": "entry that requires approval",
}
```

The value describes the domain entry after the change. Events exist only for changes made while the Compliance API was on, so an entry added before it was first turned on has no creation event. The Claude Tag API is a beta limited to Claude Enterprise organizations.